An unexpected `wait` call after a job is over can trace back to how the job was closed. In async tools on the Claude Messages API, Claude calls `wait` to pause for results of calls marked `status: "running"`, and it might do so for more output when the closing `tool_result` said nothing. The API raises no objection to such a block, which is a `completed` result with no `content`. Applications should write a few words in it, such as `Job 12 has finished.`